A newly hired paralegal has a finished vendor review in front of him and a purchasing colleague waiting for the short version. He is unsure what to type so that Claude writes for someone who is not a lawyer.

In the commercial-legal plugin of Anthropic's claude-for-legal repository, this job belongs to the stakeholder-summary skill, which turns a completed contract review into a brief business-facing summary. The skill lists the phrases it is meant to be used for:

- "summarize for the business"
- "write this up for [stakeholder]"
- "explain this to procurement"
- "non-legal summary"

For the paralegal, "explain this to procurement" fits directly. The skill is also meant for cases where none of those phrases comes up but a review is done and needs to go to someone outside legal.